**Rollback with `memory_versions.retrieve()` and `memories.update()`**

These two Python SDK methods together roll back a memory in a Claude Managed Agents memory store (beta), which has no dedicated restore endpoint. The first fetches the chosen memory version, an immutable snapshot identified below by `version_id`. The second writes that version's `content` back through `POST /v1/memory_stores/{memory_store_id}/memories/{memory_id}`. When the parent memory has been deleted, `memories.create()` takes the place of update, provided the version is still retained.

```python
version = client.beta.memory_stores.memory_versions.retrieve(version_id, memory_store_id=store.id)
client.beta.memory_stores.memories.update(
    memory_id=mem.id,
    memory_store_id=store.id,
    content=version.content,
)
```